**`strictKnownMarketplaces` and `blockedMarketplaces` in `managedSettings`**

`strictKnownMarketplaces` (an allowlist) and `blockedMarketplaces` (a blocklist) became supported in host-supplied `managedSettings` in version 0.3.282 of the Claude Agent SDK for TypeScript. They combine with admin policy in different ways. The host's allowlist applies only where admin policy sets none. The host's blocklist adds to the admin's blocklist.